**Stopping page retrieval across an organization**

An administrator who wants agents to stop retrieving web pages can do so without ending their work. In Claude Managed Agents (beta header `managed-agents-2026-04-01`), the effect within a session is that the agent receives an error result in reply to a `web_fetch` call, after which the session goes on. The control for this is the organization's web fetch setting, which the administrator turns off in the Claude Console on the page named Capabilities.